The 4.x Claude models that work with Enterprise Frontier Safeguards (EFS) for customer traffic are Claude Opus 4.8, Claude Opus 4.7, Claude Opus 4.6, Claude Opus 4.5, Claude Sonnet 4.6 and Claude Haiku 4.5. This list of six applies to the Claude API and to Claude Models on Google Cloud (Anthropic managed), where support is in beta on the Messages API. With EFS, a company's eligible customers use supported models while safety data goes to a bucket that the company or the customer holds.